**Q: What happens in the commerce-agents shopping agent when the model keeps calling tools round after round? And which round does the customer's reply text come from?**

The `shopping_agent_runtime` package in anthropics/commerce-agents limits tool rounds with `max_tool_iterations`. After that many rounds, the last round runs without tools.

As for the reply, its text is the turn's last round, and it comes after the components and the chips. That ordering differs for a model before 5.5, which gets a separate loop in which the turn ends on its chips (`round_closes_turn` in `commerce_common/turn.py`). Both the tool-round limit and the reply ordering are behaviors the Messages API runtime adds on top of `shopping_agent.executor`, the module through which it executes tool calls.